A database hiccup at a food-delivery company sets off five separate alarms in three channels. Arjun, the on-call engineer, wonders whether an AI teammate would replace their alarms or help untangle them, and what it could do for a service launching soon with no alarms at all.

In Anthropic's On-Call Kit, Claude is never the detector. Existing alerting stays primary: alerts fire into channels, and page-worthy ones page humans directly. Claude's role is to watch the alert channels, triage what fires, and correlate across them, since five alerts are often one incident.

For a new service with no alerts yet, Claude drafts conservative starter rules. It does not install them; a human installs them before launch. For Arjun's upcoming service, that means receiving Claude's draft rules and putting them in place himself or through a teammate.